**Q: I assumed that using `status` on a `tool_result` at all forces me to declare the wait tool. True?**

Not on its own. On the Claude Messages API, the first result of any tool that your application runs can carry `status: "completed"` or `status: "failed"`. Both values end the call right away, so such a call isn't async and doesn't need the wait tool (type `wait_20261101`, name `wait`) in `tools`. The wait tool, which Claude calls when it has nothing to do until a result arrives, becomes required when `messages` contain a running result or a late result. This first result needs no wait tool:

```json
{ "type": "tool_result", "tool_use_id": "toolu_01", "status": "completed", "content": "3 files found." }
```